A packing-shed clerk has entered the same batch of picking labels twice and wants the duplicates removed. He is wary of handing this to an AI assistant, since a record deleted by mistake might be gone for good.

The agri-mcp.tcit.cl connector, which lets Claude work inside the cloud farm-management platform AGRI, labels its tools with this risk in mind. Read tools are marked read-only. Delete tools are marked destructive. The purpose of the marking is that Claude asks before making irreversible changes. In the clerk's case, looking up records uses tools marked read-only, while removing the duplicates falls to a delete tool such as `agri_delete_harvest_tags`, which carries the destructive mark so that Claude asks him before going ahead. The action runs with his permissions as the connected AGRI user.